**Who controls page publishing from Claude Code on each plan**

In a Team or Enterprise organization, publishing pages from Claude Code to claude.ai starts out enabled, and an Owner has the power to disable it organization-wide through claude.ai admin settings. A Pro, Max, or Ultra subscriber has no administrator managing the feature, and each page stays visible only to its creator until that person shares it. Those five plans are the ones that offer Claude Code artifacts, provided the other requirements, such as sign-in and model provider, are also satisfied.